The `inference_geo` parameter on the Claude Messages API is one of two mechanisms that replace the legacy global routing opt-out. That opt-out applied to a whole organization and restricted all requests to US-based infrastructure. The parameter works call by call, taking `"us"` or `"global"`. It is supported on Claude 4.6 and later models, and earlier models return a 400 error. In the Python SDK:

```python
client = anthropic.Anthropic()

response = client.messages.create(
    model="claude-opus-5-6",
    max_tokens=1024,
    inference_geo="us",
    messages=[{"role": "user", "content": "List three uses of a hash map."}],
)
```